Tired of refreshing a page to watch for changes, an engineer at a retail shift-handover summarizer builds a small HTTPS receiver so that Claude Platform can notify her system. Registering its address fails with a 403, and a colleague's attempt fails with a 404.

The company offers Enterprise Frontier Safeguards (EFS) to its customers, and the failing step is the registration of a webhook endpoint. For either a 403 or a 404 error on that registration, the first place to look is Claude Platform's documented list of organization webhook errors. She compares both responses against it. If those entries don't explain the error, she asks the company's Anthropic account team.